An engineering director has inherited an old, sprawling software system that nobody left in the company can explain. He wants to know whether consultants have reported any gains on code like his.

The August 25, 2026 announcement of the partnership between Bain & Company and Anthropic gives a range. It states that Bain has helped clients achieve productivity gains of 30% to 50% across multiple client engagements. The figure carries a condition: those engagements involved complex legacy codebases that lack existing architectural context. The announcement offers the range as a sign of what Claude models combined with Bain's experience in business transformation and AI deployment can do. Technology modernization is one of the three areas in which the two firms said they would work together.